An architect has clients in three different Maryland jurisdictions and needs the actual wording of each zoning code. Maryland Community Compass, the State of Maryland's free neighborhood development platform, includes it within its Site Feasibility feature: the full zoning ordinance text for all 24 county-level jurisdictions, plus more than 100 municipalities with independent planning authority. Claude works with this text through the platform's MCP server, the connection that gives it read-only tools. The zoning tools include:

```
list_zoning_jurisdictions
list_zoning_sections
read_zoning_section
search_zoning_text
lookup_zoning_and_context
```

Because the platform holds complete ordinances for both counties and those municipalities, the architect can put questions about each client's site to Claude after adding the platform. No authentication is needed, and requests must come from a US-based network.